**Retrospective: the eval that ran cleanly and changed nothing**

A developer built an eval for a Claude-based onboarding assistant, with input questions, a runner script and a grader. It executed without errors. The product owner never used its score in a release decision. Four things went wrong with the inputs.

*The set was too small.* It had nine questions. With fewer than fifteen inputs, a single flaky case moves the score noticeably, and here one question that flipped between pass and fail shifted the pass-rate by about eleven points.

*The owner saw a summary.* The developer sent a paragraph saying that the questions "looked reasonable." A reviewer needs the actual inputs, all of them at this size, and any commentary should be measurable, such as how many cases fall in each category, which named cases stand out and what they scored.

*The cases were in the wrong place.* The owner read prompts and transcripts every day in a notebook, and the questions never appeared there. Inputs belong in whatever the reviewer already uses, whether that is a viewer, a notebook or a markdown convention, because the aim is that they get read.

*Nobody waited for a yes.* The owner's only reply was "mostly fine, but nothing about account deletion." The developer treated that as approval. A "mostly, but..." answer calls for fixing the gap and showing the revised set again before going further.

The rebuild started by loading a larger set into the notebook and asking three questions: are these representative of what the app sees, are obvious cases missing, and are any irrelevant? The owner's explicit sign-off on those questions is what makes the final score trusted. Without it, an eval is runnable and ignored.